A research project may be in trouble if the scientist cannot say which evaluation framework applies to it, or if it scores LOW on both of that framework's axes. Further red flags are a framework that doesn't fit the type of project and an absence of any explicit discussion of impact assessment. These items are listed as warning signs in Optimization Function Selection, a skill of the bio-research plugin in Anthropic's knowledge-work-plugins repository on GitHub.